**Q: Quick one: what does AADSTS7000218 mean when someone signs in to Microsoft 365 from Claude Desktop, and who fixes it?**

It comes down to one setting on the Microsoft Entra application that your agency registered for the Microsoft 365 connector in Claude for Government. `AADSTS7000218` appears at sign-in when **Allow public client flows** is set to **No** on that app registration. Change the setting to **Yes** and the cause is removed. The change is made on the app registration in Entra, so it goes to whoever administers that application, and the member has nothing to adjust in Claude Desktop. Brokered sign-in, which uses the operating system's account picker, also requires this setting to be **Yes**.